**Once I kick off a task in Claude Code on the web, I assume it's fire-and-forget and I just wait for the result. Correct?**

That isn't how it works. Each session in Claude Code on the web, Anthropic's browser-based way of delegating coding tasks (now called cloud sessions), comes with real-time progress tracking, so you can follow the work as it happens. You can also actively steer Claude to adjust course while it is still working through tasks. Every session runs in its own isolated environment.